**How to scope an MCP App before designing screens**

An MCP App is an interactive interface that appears in Claude's conversational flow. Scoping means cutting an idea down until it behaves as an extension of the conversation and stops resembling a separate app placed alongside it.

1. **Name the task.** Write down the meaningful task that the user will accomplish without breaking flow.
2. **Remove reading material.** Long-form or static content is better suited for external viewing, so leave it out of the app.
3. **Shorten the workflow.** Avoid complex multi-step workflows that exceed the scope of the display mode, meaning the placement where the app appears.
4. **Flatten the navigation.** Drill-ins, breadcrumbs and multiple views are deep navigation, a pattern to avoid.
5. **Delete any chat box.** Chat inputs and conversational UI replicate features Claude already has.
6. **Drop inner scroll areas.** Nested scrolling should be avoided because inline cards are meant to auto-fit the height of their content.
7. **Test the result against the inline card.** An inline card is a compact component embedded directly in the conversation, and it should stay focused. If what remains is a confirmation or status update, a simple selection or data display, a brief summary with optional expansion, or a quick action that continues the conversation, a card covers it.
8. **Begin the mockups.** Open the MCP Apps for Claude Figma UI kit (https://www.figma.com/community/file/1597641111449594397/mcp-apps-for-claude) and build on its components and patterns.